**What comes back after I create a credential in a Claude Tag Bundle, and which part should I save?**

Save `id`, the `apc_` value, since later requests need it. The Claude Tag API (beta, Claude Enterprise organizations only) returns a `bundle_credential` object that omits the secret. For a `bearer` credential, whose secret travels in an HTTP header, `auth` shows just the type and the header names:

```json
{
  "type": "bundle_credential",
  "id": "apc_01SvpyRQK3nN6eH9uhRA7n1q",
  "bundle_id": "capp_011CZkZjLP1cWxj5EtMmdgbq",
  "display_name": "Billing API",
  "allowed_hosts": ["billing.example.com"],
  "path_prefixes": [],
  "auth": {
    "type": "bearer",
    "headers": [{ "name": "Authorization" }]
  },
  "read_only": false,
  "last_used_at": null,
  "created_at": "2026-12-10T09:30:12Z",
  "updated_at": "2026-12-10T09:30:12Z"
}
```

The `bundle_id` field names the Bundle that holds the credential.